Last time Keiko added a rich-text editor to her agency's Nuxt site, she lost a day: packages were on different versions, an import copied from an old tutorial no longer worked, and the server-rendered page threw errors when it loaded in the browser. She is about to add CKEditor 5 to another project and wants to avoid a repeat.

According to its listing in the Claude plugin marketplace, the CKEditor plugin for Claude encodes CKEditor's official best practices and guards against common pitfalls. The ones it names are mismatched package versions, deprecated import patterns, duplicate imports and SSR hydration errors, SSR meaning server-side rendering. Three of those match what went wrong for Keiko. She asks Claude to help set up CKEditor 5 in the new project, and the plugin guides the integration with those pitfalls in view.